`CLAUDE_CODE_RETRY_WATCHDOG_MAX_USAGE_LIMIT_WAIT_MS` is an environment variable added in Claude Code 2.1.301. It works with unattended retry mode, the mode associated with `CLAUDE_CODE_RETRY_WATCHDOG`. With the new variable, a request that reaches a usage limit whose reset is too far away is ended, where unattended retry mode would otherwise wait for the limit to reset.